**Q: Tool access in Claude: what are the options?**

There are three, and each one handles your connectors (connected services) differently:

- **Auto** is the default. Claude decides dynamically which connectors to load based on what you're working on.
- **Always available** loads every connector at the start of the conversation.
- **On demand** loads nothing until Claude searches for the right connector for your request, and then it loads only the most relevant ones.

If you've never touched the Tool access setting, Auto is the mode you're using. You pick the mode per conversation.